`session.status_idled` and `session.outcome_evaluation_ended` are webhook `data.type` values in Claude Managed Agents. Their counterparts on the server-sent events (SSE) stream are spelled `session.status_idle` and `span.outcome_evaluation_end`. The two sets are separate namespaces, so SSE constants must not be reused in a webhook handler. This Python SDK fragment, where `event` comes from `client.beta.webhooks.unwrap()`, matches the webhook spelling:

```python
data = event.data
match data.type:
    case "session.status_idled":  # not the SSE name session.status_idle
        session = client.beta.sessions.retrieve(data.session_id)
```